Two client IDs are in play when people sign up with Claude from your connector (beta), and Claude's incoming request doesn't use the one from your OAuth app. It carries the ID by which your own server identifies Claude, written below as `CLAUDE_CLIENT_ID`:

```text
https://auth.example.com/authorize?response_type=code&client_id=CLAUDE_CLIENT_ID&...&idp_hint=claude
```

The browser lands on this URL, your authorization endpoint, once the person has chosen **Continue with Claude** in Claude's dialog box. That choice is what adds the final parameter, `idp_hint=claude`.